**`ZoomSDKManager` in the Zoom Video SDK for Windows (C#)**

`ZoomSDKManager` is the class at the center of the C# quick start in the video-sdk/windows skill, part of the partner-built Zoom plugin for Claude in the anthropics/knowledge-work-plugins repository. The example imports the `ZoomVideoSDK` namespace, creates a manager, calls `Initialize()`, and then calls `JoinSession` to enter a video session. The session name, JWT token and user name shown are placeholders that a real application replaces.

```csharp
using ZoomVideoSDK;

var sdkManager = new ZoomSDKManager();
sdkManager.Initialize();
sdkManager.JoinSession("my-session", "jwt-token", "User Name", "");
```